**Certain and possible refusals while a run is open**

Not every blocked request fails equally reliably when a Claude Managed Agents (beta) session has an open workflow run, meaning an unfinished execution of a program the agent wrote to run agents. Session archive and delete are unpredictable: in any session status they might succeed or might return 400. Changing the session's `agent` is refused even if the run is paused. So is archiving a running or idle run's thread, unless the server has archived it already, which is the server's job. The 400's `error.details.error_code` for these refusals is `"workflow_run_open"`, which archive and delete can also carry.